A museum's collections team wants Claude to accumulate notes on artifacts between sessions and save them in the cloud bucket the museum already uses. One service is written in Java and another in C#, and nobody wants to hand-code the request-and-reply cycle twice.

The Claude memory tool, which lets Claude keep files under `/memories` in storage the application controls, has helpers in four SDKs. Each helper handles the tool interface and the tool-use loop, leaving the team to supply the storage.

- **Java:** implement `BetaMemoryToolHandler`.
- **C#:** subclass `BetaAbstractMemoryTool`.
- **Python:** subclass `BetaAbstractMemoryTool` as well.
- **TypeScript:** use `betaMemoryTool`.

Cloud storage is one valid backing; files on disk, a database, or encrypted files work too. The helpers sit in each SDK's beta namespace, although the memory tool itself needs no beta header. The team's storage code must still confine operations to `/memories`.